A hospital-supply distributor has a watcher that emails team leads whenever Claude's configuration in their Slack channel changes. It fires on any newer timestamp, and leads keep receiving alerts where nothing looks different.

The timestamp is the channel's `updated_at` field in the Claude Tag API, a beta for Claude Enterprise organizations only. The Java and PHP SDKs call it `updatedAt`, and C# and Go call it `UpdatedAt`. It advances when a setting is changed through the API, in claude.ai, or in Slack. It may also advance for a change that appears in no response, which can explain the empty alerts.

A later value should prompt a fresh read, since it doesn't prove that a setting changed. The watcher can save the last settings it saw, fetch the channel again when `updated_at` advances, and email only if the two sets differ.